**Letting your proxy see which developer is behind the traffic**

If your proxy needs the developer's email and identity provider (IdP) subject, Claude apps gateway can pass both as headers once you enable `forward_user_identity`. The regular route for email, groups and sub runs IdP → gateway → Claude Code CLI, where the CLI adds the values to its OTLP telemetry exports. With the setting on or off, the gateway does not send this identity data to Anthropic.